Ten seconds is how long a lawyer should need to learn three things from a trademark triage memo: what was found, what was not, and what must happen before anyone adopts the mark. To meet that target, the writing is to be crisp, concrete and honest about scope, without hedging prose. Hedging is unnecessary because the guardrail at the top of the memo and the "this skill does not conclude" line on confusion already mark the limits. These tone instructions for Claude come from `/ip-legal:clearance`, a skill in the ip-legal plugin of Anthropic's claude-for-legal repository.